English language arts rule R6 of Anthropic's `k12-lesson-differentiation` skill forbids making a "below-level version" of a reading text by simplifying sentences or reducing length. If the text is truly inaccessible, for example because of a student's language status, the teacher plan flags it as a separate ELD (English language development) consideration, not a standard differentiation tier. For writing, the same prompt is used across all tiers by default; the number of required examples or the structural support may vary, but the task must not.